The word "stop" refers to the agent being halted in a Claude Managed Agents session with async tools, which are in beta on select models. What it usually does not do is end the agent's scripts, the short programs that call tools. Those generally remain open. A stop can be brought on by the budget, by a refusal, or by many kinds of error.